Taking steps off the model is a latency lever for agent loops on the Claude API. A format conversion, a lookup by key, or arithmetic that the application can perform needs no model call. Moving such a step into application code removes a call from the loop, along with the time to first token (the wait before output begins) that the call would have paid.